After annotating a diagram of her service, a backend developer wants text she can paste into Claude that says what she was looking at and what she wants changed. In the code map template of the playground skill (Anthropic's Playground plugin, claude-plugins-official repository), the prompt output combines system context with the user's comments. It begins by naming the project's architecture and the visible layers, then gives feedback per component with its name and file path:

```
This is the [PROJECT NAME] architecture, focusing on the [visible layers].

Feedback on specific components:

**API Client** (src/api/client.ts):
I want to add retry logic with exponential backoff here.
```

Only comments the user actually added are included. When the view is not showing the full system, the prompt mentions which layers are visible.